**Q: Can I just paste the address from my browser bar into `console.url`? Self-hosted Claude Managed Agents.**

Only after trimming it. `console.url` must be an `https` address with nothing but the scheme, host, and port. A browser address often has a path after the host, and the server log then shows `console.url carries a path`. An address that isn't `https` gives `console.url is not an https URL`.

```text
Not https: http://console.example.com:8443
Has path:  https://console.example.com:8443/agents
Correct:   https://console.example.com:8443
```

Restart the server after the fix. This setting gives risk detection emails their link to the console, so if emails arrive without one, set `console.url` and apply the change.